**Tracing a new Claude Console organization to its first administrator**

If an organization owner sets up a Claude Console organization under the parent that their own organization belongs to, the Claude API compliance feed (`GET /v1/compliance/activities`) records it. From that record you can read who was made the initial administrator, in `admin_email`, and which parent the two organizations share, in `parent_organization_id` (for example "parent_org_01HX..."). The activity type to look for is `platform_organization_created`.